**Q: I run a small shop and payday always makes me nervous. How does the cash flow forecast in Anthropic's small-business plugin work out whether I'll come up short?**

The cash-flow-snapshot skill has Claude compare the payroll amount with low-band cash on hand just before payday. That figure is the opening balance plus inflows minus outflows, taken at the pessimistic end of the confidence range. The skill's example flag reads: "Payroll (USD 22,000) hits April 15. Opening balance USD 31,000 on April 1, plus inflows, minus outflows, puts low-band cash on hand April 14 at USD 19,200. Shortfall risk: USD 2,800." This payroll crunch flag needs a sourced opening balance. The skill tells Claude never to assume one.